**CLI command to opt one Bedrock project into Anthropic's EFS?**

Use the project enrollment command with the program identifier `anthropic-efs`:

```bash
aws bedrock put-trusted-access-program-project-enrollment \
  --program-identifier anthropic-efs \
  --project-identifier "$PROJECT_ID" \
  --opt-in enabled \
  --region us-east-1
```

This is how a platform, meaning a company that serves Claude to its own customers through Amazon Bedrock, turns on Enterprise Frontier Safeguards (EFS) for a single end customer. `PROJECT_ID` identifies the Bedrock project you created for that customer alone. In the onboarding order, enrollment comes after you link the project to the customer's user profile and save the bucket and key on the project. Note the identifier: `anthropic-efs-platform` is the one used for your account's application to become a platform, while project enrollment takes `anthropic-efs`.